For a year, a brewery's recipe-scaling tool has told Claude Opus 4.6 how many tokens it may spend reasoning before it answers, and the developer adjusts that number by hand whenever results look shallow. On the Claude API this setup is extended thinking: `thinking.type` is `"enabled"`, and `budget_tokens` fixes the depth. It is deprecated on Claude Opus 4.6 and Claude Sonnet 4.6.

The replacement is adaptive thinking combined with effort. The type becomes `"adaptive"`, the budget is removed, and a named level in `output_config.effort` takes over as the depth control. These are the arguments to `client.messages.create` in the Python SDK:

```python
# Extended thinking
thinking={"type": "enabled", "budget_tokens": 10000},

# Adaptive thinking
thinking={"type": "adaptive"},
output_config={"effort": "high"},
```

The effort level should be settled by the brewery's own evaluations, since the old token count is not meant to be converted into a level.